**Q: Binder Gauntlet jobs on our Kubernetes cluster sit in Pending. Why?**

The guide for Binder Gauntlet, the binder-design skill in anthropics/life-sciences, lists three likely reasons. No GPU node is free, your GPU pool needs a node selector or toleration, or your cluster names the GPU resource differently.

Read the pending pod's Events lines, or ask Claude to describe the pod and read them to you. Then correct the Kubernetes block of `TOOLS.md`, the file that tells Claude how to run tools in your environment. Your platform team can tell you what a GPU job in that namespace must carry. For related problems, the skill's `cluster/README.md` covers more cases, including image pull errors, volume access modes and OOMKilled.